After inheriting a ten-year-old booking platform, a staff developer notices that different teams picked different libraries for making web requests and for parsing data. She suspects this is a security cost but has only an afternoon to investigate.

Anthropic's "Zero Trust for AI Agents" guide describes this pattern as common. Most large codebases, it says, accumulate multiple libraries doing the same job, such as several HTTP clients or several JSON parsers, and each adds attack surface for no functional gain.

The guide's recommendation is to audit the dependency tree for redundancy. She would point a frontier model at the project's lockfile and ask two questions: which dependencies overlap, and what migration would look like. According to the guide, this is typically a one-hour exercise that surfaces consolidation worth doing, which fits the time she has.